**Token economy across Claude model tiers**

Token economy, in an eval-driven Claude cost search, refers to smarter model tiers spending fewer tokens per task. The size of the saving depends on the workload's regime and on which pair of models is compared. The economies measured so far are single-draw readings. They should be treated as showing a direction and not a magnitude when judging whether a higher tier could be cost-plausible.